**Q: Am I right that an emergency system change can be approved after it goes in and still fit the change management controls in Anthropic's audit-support skill?**

You are right, provided it follows emergency change procedures. The audit-support skill in Anthropic's finance plugin describes those procedures as documented and approved post-implementation. They are one of five change management controls that it lists under IT general controls (ITGCs), the controls over the IT environment. The other four say that change requests are documented and approved before implementation, that changes are tested in a non-production environment before promotion, that development and production environments are separated, and that changes receive review and post-implementation validation.